A new hire on a data team has been given access to her firm's portfolio data but doesn't yet know what is in it, how the pieces relate, or which fields exist. She wants to look around before building anything.

The Lumonic plugin for Claude, which connects Claude to portfolio monitoring and reporting data, lists discovering entities, fields, dimensions, and metrics among its uses. Eight of its tools deal with namespaces, entities, dimensions, schemas and discovery:

```
namespaces_list
namespaces_list_relationships
entities_list
entities_list_related
dimensions_list
schema_groups_list
schema_list_properties
discovery_search_properties
```

Namespaces have two tools, entities have two, and schemas have two, `schema_groups_list` and `schema_list_properties`. Dimensions have one, `dimensions_list`, and `discovery_search_properties` is the one discovery tool. Whatever Claude finds through them stays within the Lumonic workspaces and data available to her as the authenticated user.